A developer builds a trip helper for a travel booking site on Claude Platform. Travelers type questions in their own words, and a system prompt tells Claude to discuss only the traveler's own bookings. The company plans to offer its customers Enterprise Frontier Safeguards (EFS), and the developer assumes the prompt makes the helper restricted.

The classification that matters is promptable versus non-promptable. A promptable offering accepts open-ended instructions and returns open-ended output. A non-promptable one reliably limits instructions, output, or both. A system prompt by itself does not create that limit; the product has to enforce it with guardrails.

If guardrails ensure travelers get only answers about their own bookings, the output is limited and the helper is non-promptable. When unsure, the developer contacts the Anthropic account team before launch, describes the inputs, outputs and enforcement, and treats the helper as promptable until an answer arrives.